**Choosing what a Claude Security shell scan covers and shows**

To look for vulnerabilities only in the current branch's changes, add `--changes`; leave it off to scan the codebase. For a full-screen view, and with Node.js 18 or later installed, add `--tui`. Both flags belong to the Claude Security plugin's `claude-security` command, run in your repository with the provider that receives your code (Windows substitutes `--no-sandbox` for `--provider`):

```bash
claude-security --provider anthropic --changes
```

The remaining options are listed by `claude-security --help`.